**What made large language models possible**

Modern large language models (LLMs), including Claude, were made possible by three developments. The first is the transformer architecture, a design for building the model. The second is vast training data for the model to learn from. The third is massive compute, meaning computing power on a very large scale. These three form the technological foundation of LLMs, which are a kind of generative AI that creates new content.